Client-identifying information is an ask-first item in Claude Academy's example nonprofit AI use policy, so staff consult the policy owner before using it in Claude. The category includes names, service history, assessments, case notes and anything about minors. For some programs, being identified as a client is itself sensitive, so the policy owner decides once whether client names are ask-first or off-limits for the organization. Health and disability details stay out unless the organization has the HIPAA-ready version of Claude, which is available on Enterprise plans only. Immigration status is treated the same way as health details.